For optimizations that must be applied across multiple files, based on performance patterns found throughout a project, Anthropic points developers to an agentic coding tool that runs in the terminal. Its October 6, 2025 article "Optimize code performance quickly" gives two commands, the first to install the tool and the second to start it inside a project:

```
npm install -g @anthropic-ai/claude-code
claude
```

The tool these commands install and launch is Claude Code.